Google Ads and Meta Ads Skills by PaidSync.ai is a plugin in the Claude marketplace, listed at claude.com/marketplace/plugins/paidsync-ads-skills. Its listing describes the contents as free ads skills that audit, fix and build advertising and measurement setups. Five platforms are named in that description: Google Ads, Meta Ads, LinkedIn, GA4 and Tag Manager. The plugin's title mentions only Google and Meta, so its stated scope is wider than the name suggests.